The call-review skill, included in the Endgame plugin for Claude, reviews calls. It covers seven kinds: customer, prospect, partner, renewal, implementation, support and sales calls. To do the review it uses transcripts, recordings, summaries, CRM (customer relationship management) and account context. Its description lists a request for a call review among the cases where the skill should be used.